**Looking for options beyond the starter block**

A mining equipment supplier has its parts-lookup agent working on a self-hosted Claude Managed Agents server. The server calls an in-house model gateway with short-lived tokens from the `oauth_exchange` credential supplier. The developer's settings contain only the basics: `assertion` with `url` and `auth`, and `exchange` with `token_url` and `grant_type`. A colleague mentions options named `renew_before` and `ca_file`, and the developer is about to guess where they belong.

Both are real settings, and guessing is unnecessary. The Configuration reference for self-hosted Claude Managed Agents has two tables that cover the further options: one for model gateway settings and one for short-lived token settings. Look up `renew_before`, `ca_file`, and any other option there before adding it to the settings file, then restart the servers so that the change applies.